**Briefing for administrators: Claude Code 2.1.323**

Four items in version 2.1.323 of Claude Code matter to people who manage it for an organization.

**Proxy configuration.** Requests for organization settings and policy no longer use a proxy that is set only by the `ALL_PROXY` environment variable. If your network needs a proxy for those requests, set `HTTPS_PROXY`. Machines that rely on `ALL_PROXY` alone are the ones to check.

**Code Mode.** The release added an experimental, opt-in feature called Code Mode, in which Claude writes JavaScript to call its tools. The page https://code.claude.com/docs/en/code-mode covers both how to turn it on and how to turn it off for an organization.

**Auto mode model in managed settings.** `CLAUDE_CODE_AUTO_MODE_MODEL` is now supported in managed settings for Claude Desktop sessions on third-party providers. The support depends on the desktop app: it takes effect once Claude Desktop includes this version of Claude Code.

**More detail about tools and models.** Two improvements report information that helps with diagnosis:

- The `/mcp` command shows how many of an MCP server's tools were left out because the API would reject their input schema, and it gives the reason.
- The Claude apps gateway's `/v1/models` endpoint states `max_input_tokens` for models whose context window is certain on every upstream. The condition is part of the change: the value is stated when that certainty holds across all upstreams.

Of these four, the proxy item can call for a configuration change, Code Mode is off unless someone opts in, and the auto mode setting waits on a Claude Desktop release.